**Can a linked document be converted to a stable form later?**

Not without editing history. The Claude API's preserved thinking check compares the conversation ahead of each replayed `thinking` block, and changing an earlier image or document block away from a `url` source registers as a change. The decision belongs at the start: when content will be referenced across turns, the first request that includes it should already use base64 or a `file_id`.